**Using every run, successful or not, to improve a draft**

Finding out what a skill missed, which parts of it could be removed and what set off false positives requires trying it on real tasks. The successful runs count as evidence along with the failed ones, so the whole set of results is returned to the creation process. This is how authors of Agent Skills refine through real execution, a step that most first drafts need.